The time-to-assignment metric for support ticket routing records how long a ticket waits between being submitted and being assigned. Best-in-class systems often keep the average under 5 minutes. Many aim for near-instantaneous routing, which LLM implementations, such as a router built on Claude, make possible. The metric can be useful whether or not an LLM is part of the system.